# Extending Claude: connectors, skills and plugins

The Claude apps have three features for fitting Claude to a person's or team's work. Each answers a different question.

**Connectors** answer "what can Claude reach?" A connector gives Claude access to tools and data in Google Drive, GitHub, Slack, Microsoft 365, or any MCP server (MCP is an open standard). Someone who wants Claude to see their files, Slack messages, calendar, or codebase needs a connector.

**Skills** answer "how should Claude do this task?" A skill is a set of reusable instructions, scripts, and resources that Claude loads when they are relevant. A team with its own way of writing a weekly status report would capture that method in a skill, so that Claude does the task the way the team does it.

**Plugins** answer "how do we hand this setup to others?" A plugin bundles skills, connectors, and more into a shareable package for chat, Cowork (Claude working toward a goal on the desktop), and Claude Code (Claude's agentic coding tool for the terminal and IDE). It is the choice for giving a whole team a ready-made setup.

The three fit together in layers. For the status report, a Slack connector supplies the messages, a skill supplies the team's method, and a plugin packages both for colleagues.

A developer who wants to make a plugin or connector for other people follows the **Build for Claude** path: build a plugin that people use inside Claude, then list it in Anthropic's directory.